XML structuring is the practice of giving each type of content in a Claude prompt its own tag. It lets current Claude models, including Claude 4.6 and later models and Claude Haiku 4.5, parse a complex prompt unambiguously, and it reduces misinterpretation. The technique is especially useful when instructions, context, examples and variable inputs appear together. `<instructions>`, `<context>` and `<input>` are example tag names.

```xml
<instructions>Write a two-sentence summary of the review.</instructions>
<context>The summaries appear on a bookstore's product pages.</context>
<input>{{REVIEW}}</input>
```